Bundle errors in the Claude Tag API (beta, Claude Enterprise organizations only) are a group of four codes: `bundle_on_call`, `bundle_attachment_not_supported`, `cmek_operation_unsupported` and `cmek_not_ruled_out`. Each has status `400`. They arise from requests that change a Bundle's instructions, repositories, plugins, credentials or domain entries. CMEK in the last two codes refers to customer-managed encryption keys.